On her first Monday as a sales representative, Aiko expects to spend the morning clicking through consent screens for the CRM, the calendar and the pricing tool that her AI assistant uses. Instead she signs in once with her work account and the approved tools are available.

Her employer uses the Enterprise-Managed Authorization extension for the Model Context Protocol (MCP), and those tools are MCP servers. With this extension, employees authenticate a single time through single sign-on with their corporate identity, the same credentials they use for email, Slack and other work tools. The company's identity provider (IdP) then issues tokens that grant access to approved MCP servers without additional per-server authorization prompts.

The single login covers only servers that company policy approves for Aiko. For a server she isn't authorized to use, she receives an appropriate error.